cwc-makers, Anthropic's Claude Code plugin for the Code-with-Claude Makers Cardputer kit, has three components, all of which the user can invoke:

- `/maker-setup`, a slash command defined in `commands/maker-setup.md`, clones the repo and runs full onboarding.
- `/m5-onboard` is a skill in `skills/m5-onboard/`.
- `/cardputer-buddy` is a skill in `skills/cardputer-buddy/`.

The intended entry point is `/maker-setup`. Claude also triggers the two skills automatically when they are relevant.